The `/debug-zoom` workflow in the Zoom plugin for Claude opens with a localizing step. Before asking for evidence or proposing causes, Claude is told to identify which layer of the Zoom integration is failing. The skill names six candidate layers: auth, API request, webhook, SDK init (the initialization of the SDK), media/session behavior, and MCP transport. The remaining four steps of the workflow come after this identification.